**Clearing an environment's description in the Claude API: null or empty string?**

They give different results, so pick by what you want stored. In a request to the beta Update Environment method (`POST /v1/environments/{environment_id}`), the `description` field behaves in three ways. Sending null clears the description to null. Sending `""` stores an actual empty string. Leaving the field out preserves whatever description the environment already has. To remove the description altogether, use this body:

```json
{
  "description": null
}
```

When you set new text instead, the description has a maximum length of 1024.